**Q: Can I keep one shared env file with all my Anthropic credentials and copy it to both my laptop and the Managed Agents worker box?**

Don't. In a self-hosted sandbox setup (beta) on the Claude API, the agent's tool calls execute on the worker host and could read a Claude API key stored there. Split the credentials by machine.

The worker host runs the worker and gets these two variables:

```bash
export ANTHROPIC_ENVIRONMENT_KEY="sk-ant-oat01-..."
export ANTHROPIC_ENVIRONMENT_ID="env_..."
```

The environment key authenticates the worker to its queue. Your laptop holds `ANTHROPIC_API_KEY`, set to the Claude API key, and uses the `ant` CLI or an SDK to create sessions and read queue stats. Those calls need the environment ID too.